A computer science student on a Windows laptop wants a Claude Code plugin gone from his coursework folder. He uninstalled it at project scope and saw a success message, but it remains in the list. On Windows, at project or local scope, Claude Code's `installed_plugins.json` can hold two install records for one folder under differently spelled paths, and the first uninstall removed only one.

The fix is to run the same uninstall command again, with the same `--scope`, from the same folder. The second run finds no record under its own spelling of the path, so it removes the one under the other spelling. Listing the plugins afterward confirms that the row is gone:

```shell
claude plugin uninstall <name>@<marketplace> --scope project
claude plugin list --json
```

Before v2.1.295, the second run fails with `Plugin "<name>" is not installed in project scope`. On those versions he runs `claude update` and then repeats the uninstall.